**Q: We run NetSuite. Can the TRES Finance plugin for Claude Code tie a crypto payment to an open bill and push it over, or does it support other accounting systems only?**

NetSuite is supported, along with Xero and QuickBooks Online. The `tres-invoice-bill-matching` skill matches a TRES ledger transaction to an open invoice or bill in your ERP (enterprise resource planning) system, on either the accounts payable or accounts receivable side (AP/AR). It picks the payment account from the chart of accounts (COA). Aligning the fiat values is an optional step. The skill then syncs the transaction to the connected ERP.